**Q: Our admin turned on Google Drive for Claude Tag in our channel. Does each of us have to enable it every time we start a thread? That sounds tedious.**

No. A new thread in a channel where the Claude Tag Google connector is on picks up the connector by itself, whether the service is Google Drive, Google Calendar, or Gmail. Start the thread, mention Claude, and ask for the document you need.

The exception is a thread that already existed: there, ask Claude to use the service by name. Keep in mind that this connector is shared and uses its own credential, not yours. If the admin added it with Google sign-in, Claude can read only what that signed-in Google account can see.